**Has Pratham already moved all 15,000 women in its Second Chance program onto the Claude-powered pipeline?**

Not as of the Claude case study on Pratham, which described that move as a plan. Second Chance was serving 15,000 women preparing for India's grade 10 exam, and it planned to migrate fully to the Claude-powered pipeline by the end of 2026.

What had been completed was a separate figure. The Claude-powered Anytime Testing Machine, Pratham's practice assessment system, had finished more than 1,500 student assessments across 20 schools. Pratham planned to expand it to hundreds of thousands of students across India.